**When is it worth putting material in a Claude project instead of attaching it to a chat?**

I paste the same style guide into new chats several times a week and my limits drain fast. Is there a smarter setup?

**Answer:** Move it into a project. In the Claude apps, anything you expect to reference more than once belongs in a project, because documents uploaded there are cached, meaning stored for reuse. When you draw on that content again while it is still cached, the cached portions count less against your usage limits than new content does. Caches do expire after a period of inactivity, so if you return to the project after a long break, your first message counts that content in full again.